A company is retiring its trivia game, but old installs still call Claude and run up charges. The game uses App Attest through Claude for Foundation Models, the beta Swift package for the OS 27 betas, so devices hold short-lived tokens tied to an app integration in the Claude Console.

Revoking that integration stops a retired or compromised app. Open `platform.claude.com/keys/app-integrations` and find it; the list spans all workspaces in the organization, and the **Workspace** filter narrows it. At the end of its row, open **More actions** (three dots), select **Revoke** and confirm. Outstanding tokens are revoked, and devices can't obtain new ones.

Check the bundle IDs first. Revocation is permanent and hits every bundle ID in the integration, including any sibling app registered there. Restoring access takes a new app integration and an app update passing its client ID to `.appAttest(clientID:)`.